The numbers don't match at a home-energy monitoring startup. A developer knows of a Claude key used across several workspaces, but it never appears in her report, even when she filters on the default workspace's ID in the hope of catching strays.

The filter in Anthropic's Admin API explains the gap. An organization-scoped key, one that can work in several workspaces, is not returned under any `workspace_id` filter. Passing the default workspace's ID returns only keys scoped to the default workspace. Dropping `workspace_id` lists every Developer API key that her credential can list, organization-scoped ones included. In the Python SDK:

```python
client = anthropic.Anthropic()

# Active keys in one workspace
in_workspace = client.organization.api_keys.list(
    limit=10, status="active", workspace_id="wrkspc_01JwQvzr7rXLA5AGx3HKfFUJ"
)

# No workspace filter: includes organization-scoped keys
all_keys = client.organization.api_keys.list(limit=10)
```

Iterating over either result fetches more pages as needed.